More sensitive Department of Defense workloads lay beyond the authorizations Anthropic announced for Claude on April 2, 2025, which were FedRAMP High and DoD Impact Level 2 (IL2) on Google Cloud's Vertex AI. Anthropic presented those two as progress for government customers and as groundwork for a later goal that would open such workloads to Claude: compatibility with IL5.